**Read the profile or ask the user: a comparison**

In the Claude for Manufacturing plugin, the `onboarding` skill writes a plant profile in the `## Plant context` block. The `data-consolidate` skill, which joins exports and connector data into one dataset, relies on that profile where it has an answer and follows a defined fallback where it does not.

| Question | The profile answers it | The profile does not |
|---|---|---|
| Export folder path | Read the path, file inventory and refresh cadence, all owned by `onboarding`. | Ask for the path once, carry it through the run, and offer `onboarding`. |
| ERP scope | Limit each pull to the subsidiary, locations and parts in `### ERP scope`. | Report *scope not set* and ask "Which of these items are your plant's parts?", showing what a filter would catch. |
| Connector and export with zero or low key overlap | Read the *Source of truth* line. | Ask which is authoritative. |

Each row carries further rules. Until the scope question is answered, Claude picks no filter silently and gives no single figure for "how many parts". When a connector and an export of the same entity share few or no keys, they are not two views of one system. Only the authoritative one is joined, the other is set aside by name, and the two are never merged.

The scope entry can also declare production work orders **MES only**, meaning the ERP holds none. Work order identity then comes from the export of the MES, the system that reports actual production, and the skill mentions this once.

With an empty or missing folder the order is reversed: Claude asks once for a date window and runs connector-only. An unattended run (Chain 3, triggered host-side) cannot ask, so it uses the profile's production-day range. Either way the window is described as chosen, not inherited from a file.